**Removing notes that the Claude memory view doesn't list**

The saved memory that Settings displays on the legacy Claude memory experience has a gap that matters for cleanup: it omits the working notes of Claude Duet. This holds in both layouts, whether the memory is opened from Settings > Your Claude or from Settings > Capabilities. A person who wants those working notes gone removes them by deleting their Claude Duet data. The legacy experience is the earlier version of memory from chats, still used by a small number of people.